A CTO at a healthcare software company must decide whether to let an AI agent into the team's chat workspace and wants to know what persuaded a peer. For Medallion, which automates credentialing, licensing, and payer enrollment, CTO Armaan Sarkar named three things that made the company comfortable rolling out Claude Tag, Anthropic's beta Slack teammate. First was choosing the right workstreams free of protected health information (PHI). Second was expert review: in-house experts oversee and correct answers. Third was automated validation: the actions that Medallion's systems take from these policies are audited and validated on their own. The first point matters because, as of Anthropic's September 14, 2026 article, Claude Tag wasn't yet covered by Anthropic's Business Associate Agreement.